**What an MCP client returns after the user clicks "Confirm"**

A user who presses "OK", "Confirm" or "Submit" on an elicitation prompt (a Model Context Protocol server's request for user input) has given explicit approval. If the prompt was a form, the client passes back the entered values in `content`, shaped to the schema the server requested, as in `{"action": "accept", "content": {"propertyName": "value", "anotherProperty": 42}}`. If the prompt asked to open an external URL, no `content` field is included:

```json
{
  "action": "accept"
}
```

In both form mode and URL mode, the 2026-07-28 MCP specification names this outcome the accept action, written `"accept"`.